**Accepted does not mean strict: paths in agent search lists**

Passing validation tells a developer that `example.com/blog` is a legal value, but not that it will be enforced like a host rule. The provider behind an agent's searches treats anything with a path suffix as a URL pattern. Given the choice, a developer using Claude Managed Agents with the `managed-agents-2026-04-01` beta header should write a plain hostname such as `example.com` in the domain list of the `web_search` entry.